Mei-Lin reviews pull requests for a small education startup. A teammate has built the sign-in step that lets their AI tool get permission from an outside server, and staff often have both a personal and a work account. She wants a structured check before approving it.

The mcp-oauth-connection-review skill fits. It comes in MCP Connections - Automations.app, a Claude marketplace plugin by Automations.app, and it plans or reviews an MCP OAuth authorization flow, the process by which access to an MCP server is authorized through OAuth.

The skill works with four things: resource and authorization-server metadata, issuer/resource binding, PKCE and explicit account selection. The last of these speaks to Mei-Lin's worry about staff with two accounts, since the account is chosen explicitly. Because the skill plans as well as reviews, her teammate could also use it before building the next flow.